**`requests` and `server_tool_use` in Get Per-User Token Usage**

`requests` and `server_tool_use` are row fields that count activity other than tokens in the Claude API's legacy Get Per-User Token Usage report (`/v1/organizations/analytics/user_usage_report`; Claude Enterprise plan, `read:analytics` scope). `requests` is the number of API requests in the row's scope and can be null; for sandbox or code-execution events it counts execution spans rather than HTTP requests. `server_tool_use` holds `web_search_requests`, the number of web searches made.

```json
"requests": 128,
"server_tool_use": {
  "web_search_requests": 10
}
```